Current results at a craft brewery group list an attestation on one control, but the event store holds nothing that matches it. The developer needs a start point for going back to fetch it.

This is row 10 of the daily Security posture check on the Compliance API: the Security posture endpoint shows an `attestation`, and the stored Activity Feed activities for the control are absent or all older than `attested_at`. Choose the re-read's start this way:

- With stored activities for the control, read from the newest one.
- With none stored, read from `attested_at`, inclusive.

If nothing arrives within 15 days of `attested_at`, a placeholder (a stand-in record) is stored and flagged; a first run stores it at once with no review. When an activity arrives whose `created_at` equals that `attested_at`, compared as times and not strings, it replaces the placeholder.